**Order of operations for retiring a user profile ID**

An application that is still sending a user profile's ID to the Claude API is not yet ready to delete that profile. The ID should be taken out of use first, and the deletion comes second. Developers who want to know the consequences of a deletion can find them in the User profiles guide. The call that this ordering applies to is Delete User Profile, the beta endpoint reached at `DELETE /v1/user_profiles/{user_profile_id}`.